`platform_vault_deleted` appears in the Claude Compliance API activity feed (`GET /v1/compliance/activities`) after a vault is permanently deleted on the API platform. Vaults are workspace-scoped containers holding the credentials that agents use with external tools. Deleting one also deletes the credentials stored inside it. The activity's `vault_id` field identifies the deleted vault with an ID such as "vlt_01HX...", and an optional `workspace_id` can accompany it.